An installation setting in the Claude Enterprise Plugins API states who can use an organization-owned plugin, and it applies either to the whole organization or to one group. Two methods on one path manage it:

```
POST   /v1/organizations/plugins/{plugin_id}/installation_settings/{target}
DELETE /v1/organizations/plugins/{plugin_id}/installation_settings/{target}
```

`POST` sets the setting and `DELETE` removes it. The default installation setting for a marketplace's plugins is handled by a different endpoint, `POST /v1/organizations/plugin_marketplaces/{marketplace_id}`.